# Troubleshooting missing tools and rejected calls in the MCP Inspector

**Symptom: a tool is struck through in the Tools sidebar.**
It sits under the "Excluded (SEP-2243)" divider because its `x-mcp-header` annotation, which asks for an argument to be mirrored into a request header, is invalid. Hover over the tool for the reason. One example is the header name `"Bad Header"`, where the space breaks the RFC 9110 token rules. Conforming MCP clients MUST drop such a tool from `tools/list`, and the Inspector displays it so that the cause is visible. The test config `test-servers/configs/xmcpheader-modern-http.json` shows this with `invalid_header_tool`.

**Symptom: an "Unknown Tool" panel.**
The `tools/call` was rejected with `-32602`, and the error message names a tool that the server does not list. Calling any name absent from the server's `tools/list` reproduces it.

**Symptom: an "Invalid Parameters" panel.**
This covers every other `-32602` rejection. The `trigger_invalid_params` tool in the same config produces one. Since both panels come from one code, the Inspector tells them apart by reading the message. Both appear on either protocol era, legacy (before the 2026-07-28 revision) or modern.

**Symptom: a generic failure instead of a panel.**
Only `-32602` gets those two panels, and any other code renders as a generic failure. On a modern connection, check the Protocol tab, which renders spec errors distinctly:

- `-32020` with HTTP `400`: a required mirrored header was wrong or missing.
- `-32021` with HTTP `400`: the server requires a client capability that the request omitted.
- `-32022` with HTTP `400`: UnsupportedProtocolVersion. Read `data.supported` for the versions that the server supports.
- `-32601` with HTTP `404`: the method was not found.